A decline pathway, as the Claude for Legal contributing guide describes it, should be "a scaffold, not an escape hatch." If the right answer to some category of question is "I decline to compute," the contributor should bake that refusal into the skill as a hard gate. The guide's pattern for this is the do-not-compute rule in the `/deadlines` skill of the `legal-clinic` plugin, which is stated plainly, non-overridable and owned by the skill.